**Can someone show a complete prompt where Claude pulls evidence from several files before answering? Abstract advice isn't clicking for me.**

Here is a quote-extraction prompt for current Claude models (Claude 4.6 and later, Claude Haiku 4.5). It sets a role, supplies three indexed documents, and requests two outputs in sequence: evidence in `<quotes>`, then diagnostic information derived from that evidence in `<info>`. The double-brace names are placeholders for your file text.

```xml
You are an AI physician's assistant. Your task is to help doctors diagnose possible patient illnesses.

<documents>
  <document index="1">
    <source>patient_symptoms.txt</source>
    <document_content>
      {{PATIENT_SYMPTOMS}}
    </document_content>
  </document>
  <document index="2">
    <source>patient_records.txt</source>
    <document_content>
      {{PATIENT_RECORDS}}
    </document_content>
  </document>
  <document index="3">
    <source>patient01_appt_history.txt</source>
    <document_content>
      {{PATIENT01_APPOINTMENT_HISTORY}}
    </document_content>
  </document>
</documents>

Find quotes from the patient records and appointment history that are relevant to diagnosing the patient's reported symptoms. Place these in <quotes> tags. Then, based on these quotes, list all information that would help the doctor diagnose the patient's symptoms. Place your diagnostic information in <info> tags.
```

Note that the quotes come from the records and appointment history, selected for their bearing on the reported symptoms.